An agent at a regional brewery updates inventory records for a few minutes each night, yet it holds its database permission around the clock. The brewery's IT consultant asks whether that standing permission is necessary.

Just-in-time (JIT) access, described in Anthropic's Zero Trust for AI Agents guide, removes it. JIT access grants permissions only when needed and revokes them immediately after use. The agent requests credentials for a specific operation, scoped to specific resources for a defined duration, so here it would ask for access to the inventory records when the nightly job starts. The benefit holds even if agent infrastructure is compromised, because an attacker finds no cached credentials to steal. The guide says token lifetimes should be measured in minutes rather than hours or days.